**`permission_mode="dontAsk"`, `max_turns` and `max_budget_usd`**

These three Python Claude Agent SDK settings prepare the Claude Cookbook scheduled repository reviewer for unattended use. `permission_mode="dontAsk"` never shows a permission prompt and denies anything that was not pre-approved, so the read-only review agent can run with no person present. `max_turns` and `max_budget_usd` are the bounds the recipe sets for a scheduler, limiting turns and dollar spend.

```python
ClaudeAgentOptions(
    permission_mode="dontAsk",
    max_turns=...,
    max_budget_usd=...,
)
```

The `...` placeholders stand for the limit values.